**Planning for a pause in requests on a Compose-based MCP tunnel**

Expect a period without service for new requests when you recreate the containers of a Claude Enterprise MCP tunnel on Docker Compose in the usual way. That period lasts until two things have happened: the calls that were open on the host have ended, and the replacement tunnel client has connected. An operator with a single host who wants to avoid the pause follows a separate procedure, "Apply a change with no gap on Docker Compose", provided the install meets its conditions.